Version 1.0.0 of `@anthropic-ai/sdk` is the first TypeScript SDK release on Claude API version `2026-10-21`. Five related packages track its major version: `@anthropic-ai/bedrock-sdk`, `@anthropic-ai/vertex-sdk`, `@anthropic-ai/foundry-sdk`, `@anthropic-ai/aws-sdk` and `@anthropic-ai/google-cloud-sdk`. At v1, each needs v1 of `@anthropic-ai/sdk`, while their earlier versions need a version below 1. Any of them in use should move to v1 in the same upgrade. If one is left behind, the package manager installs a second, older copy of `@anthropic-ai/sdk` for it.